An author building a plan page with the html-plan skill (anthropics/claude-plugins-community) should first try the main blocks, including mockups (`doc-mock`), call trees (`doc-calls`), data shapes (`doc-schema`) and code slices (`doc-code`). Only if none of them suits the content does the skill's blocks reference allow a fallback. The runtime ships three such fallbacks: `doc-flow` for parts and their connections, `doc-tree` for which files exist, and `doc-draft` for long text the reader edits.